Informed consent, voluntary participation, the right to withdraw and confidentiality are the participant protections that Anthropic's clinical-trial-protocol skill (anthropics/healthcare) has Claude describe in a draft protocol. They sit beside the measures that keep risk down: eligibility criteria that select patients, a dose chosen from prior data, frequent monitoring as set out in the Schedule of Activities (SoA), stopping rules, trained staff and Data and Safety Monitoring Board (DSMB) oversight. Both lists appear under Risk Minimization Strategies in the Risk/Benefit Assessment.